A shortened preview and a file path, arriving where a full tool result was expected, are normal in Claude Managed Agents (beta) when a Model Context Protocol (MCP) tool produces a very long response. Nothing has been discarded: the whole output was written to a file in the sandbox, where the model can read it. This automatic MCP tool output handling applies once the output exceeds 100,000 characters, which is about 25,000 tokens.